**Finding which users consume the most tokens**

An organization on a Claude Enterprise plan that wants to rank its users by token consumption has two Claude API routes to know about. For a new integration, the recommended one is `GET /v1/organizations/analytics/usage`, part of the Usage and Cost Analytics API. Existing integrations may still call the older route, `GET https://api.anthropic.com/v1/organizations/analytics/user_usage_report`, which returns token usage per user and needs a key with the `read:analytics` scope. That older route is the legacy report named Get Per-User Token Usage, and it counts only usage attributed to a user account.